**Standard artifacts in Claude Cowork**

Anthropic's claude.com changelog carries an entry titled "Claude Cowork now makes standard artifacts," filed under the product Claude and the feature Artifacts. The entry involves two kinds of artifact. "Live artifacts" are the kind that Claude Cowork made before the change. "Standard artifacts" are the kind used across the rest of Claude, and Cowork now makes them too.

The standard kind did not originate in Cowork. According to Anthropic, it launched first in Claude Code, and Cowork now produces the same artifacts a person gets elsewhere in Claude. The changelog's summary puts the result in one sentence: "Artifacts you make in Claude Cowork now work like any other artifact in Claude, and they're generally available." That sentence makes two claims. One concerns behavior, since a Cowork artifact works the way other Claude artifacts do. The other concerns release status, which is general availability.

Earlier work was not removed by the change. Anthropic draws the line at August 19: live artifacts made in Cowork before that date stay in the Artifacts view, and they keep working. A person who made a live artifact in Cowork ahead of August 19 can therefore still find it in the Artifacts view and still use it, even though Cowork has moved to the standard kind that Claude Code introduced.